Some trials apply one set of discontinuation criteria to individual participants and another to cohorts. Where that happens, the protocol should present the two lists separately and must make the difference between them clear, as part of its list of reasons participation may end. That guidance belongs to Section 7.2 Participant Discontinuation/Withdrawal from the Study of the NIH/FDA clinical trial protocol template, a file in Anthropic's anthropics/healthcare repository used by the clinical-trial-protocol skill.